**Naming a command in the middle of a Claude Code message**

Claude Code executes a command on its own only if the command comes first in your message, but it still helps you spell a command name that appears later in the text. After a space, enter a slash and the opening letters, as in `run the tests, then /com`. With nothing after the slash, `Tab` shows the whole command list in either renderer, fullscreen or not. This feature is mid-prompt command completion.